**Planning meeting notes: next year's budget for a Claude Opus 4.8 workload**

*Item 1: how long can we stay?* Priya reported that Claude Opus 4.8, released May 28, 2026, has the lifecycle status "Active (legacy)". It still accepts requests, and it will be retired no sooner than May 28, 2027. Marco pointed out that this date is the earliest possible retirement, so the plan should not treat it as a confirmed shutdown day. Anthropic's advice is to consider migrating to Claude Opus 5.6, the current Opus model.

*Item 2: base prices.* Priya read out input / output prices per million tokens. Claude Fable 5.2 costs $8 / $40, Claude Opus 4.8 costs $5 / $25, Claude Opus 5.6 costs $4 / $20, Claude Sonnet 5.6 costs $2 / $10, and Claude Haiku 5.5 starts from $0.10 / $0.50. Each of the five has a 1M-token context window and writes up to 128K tokens on the synchronous Messages API.

*Item 3: cached traffic.* Most of the team's input is billed as prompt cache reads, whose price is a model-specific share of the base input price. Claude Opus 4.8 pays the standard 10%, or $0.50 per million tokens. Claude Opus 5.6 pays 5% of $4, or $0.20. The 5% rate also covers Opus 5.5, Sonnet 5.6 and Sonnet 5.5, while Fable 5.2, Fable 5.1, Mythos 5.2 and Mythos 5.1 pay 2.5%.

*Item 4: freshness.* Marco compared reliable knowledge cutoffs, meaning the date through which a model's knowledge is most extensive and reliable. Claude Opus 4.8 stands at Jan 2026 and Claude Opus 5.6 at Oct 2026.

*Action:* Marco will price the workload on Claude Opus 5.6 before the next meeting.